**`gke.dns` must follow a change to node DNS**

`gke.dns` in `cma-values.yaml` describes the cluster's DNS setup to the sandbox chart of self-hosted Claude Managed Agents, with values such as `cloudDns` and `nodeLocalCache`. Revisit it when a sandbox refuses to start because a node's DNS server is reachable. The fix is to turn off LocalDNS on Azure Kubernetes Service (AKS) or NodeLocal DNSCache, and then to update any `gke.dns` value to match. NodeLocal DNSCache can also answer at the cluster DNS address.